**Same model, unedited history, reasoning still gone**

A team exports a Claude Sonnet 5.5 transcript, `thinking` blocks included, and a second team continues it on Claude Sonnet 5.5 from an unrelated account. Nothing was edited and the model did not change. The request goes through, but the model never sees the earlier reasoning, because those blocks were removed first. Blocks from earlier models would have been unaffected. The cause is account binding: Claude Sonnet 5.5's thinking blocks stay with the producing account or one linked to it.